**Ten seconds between tests of a Claude API telemetry destination**

Ten seconds is the wait to leave between two tests of the same telemetry destination, an OpenTelemetry destination registered with the Claude API. Status 429 may come back for a request sent earlier than that. A destination need not be enabled for the check, as disabled ones can be tested too, and the check alters neither the configuration nor `state` nor `delivery_health`. These rules belong to Test a Telemetry Destination:

```
POST /v1/organizations/telemetry_destinations/{destination_id}/test
```